**Q: Before the fraud-detection skill in anthropics/healthcare writes any conversion code, I get to review how our fields line up with its schema, correct?**

A: Correct. In the mapping step of the skill's LOAD-CLAIMS guide, Claude writes a mapping document, shows it to you, and gets your sign-off before writing the converter. This serves as the design review. The file lives at:

```
~/.claude/data/healthcare/fraud-detection/ingest/<payer>/mapping.md
```

For every column of the skill's canonical schema, it lists the source expression that fills the column, or `NULL — not present in source` when your data has nothing for it. To keep the files elsewhere, override the parent directory `~/.claude/data/healthcare` with `$CLAUDE_HEALTHCARE_DATA`.